**Q: I ran my test questions through Claude and saved all the answers. How do I turn a pile of text into something I can measure?**

You pass the answers through a grader. This is step 4 of the prompt evaluation workflow in the Claude Academy course on Claude with Amazon Bedrock. A grader evaluates the quality of Claude's response and assigns it a score, typically on a 1-10 scale.

The grader receives each question-answer pair, meaning the test question together with the response that Claude gave. In the course example, three pairs go in, for the questions "What's 2+2?", "How do I make oatmeal?" and "How far away is the Moon?". They come out scored 10, 4 and 9 respectively.